**Turning a C# method into something an AI client can call**

Grace has a small library of calculation methods and wants AI clients to call them over HTTP. She began sketching a controller that would describe each method and dispatch requests to it.

The Model Context Protocol (MCP) C# SDK replaces that with attributes and one registration chain. A tool is an operation that an MCP server exposes to clients. The class gets `[McpServerToolType]`, and each method gets `[McpServerTool]` together with a `Description`:

```csharp
using System.ComponentModel;
using ModelContextProtocol.Server;

var builder = WebApplication.CreateBuilder(args);

builder.Services.AddMcpServer()
    .WithHttpTransport()
    .WithTools<MathTools>();

var app = builder.Build();
app.MapMcp("/mcp");
app.Run("http://localhost:3000");

[McpServerToolType]
public sealed class MathTools
{
    [McpServerTool, Description("Add two numbers together.")]
    public static double Add(double a, double b) => a + b;
}
```

The project references `ModelContextProtocol.AspNetCore` 2.4.0 on .NET 10. This excerpt shows tool registration only, and it leaves out authorization and the required `Origin` header check.